Skill metadata, the name and description of each Agent Skill, is the only part that is pre-loaded at startup, and it is loaded for all Skills. Claude opens a Skill's `SKILL.md` only when that Skill becomes relevant, and it reads additional files only as needed. As a result, not every token in a Skill costs something immediately. Authors should still keep `SKILL.md` short: after Claude loads the file, each of its tokens competes with conversation history and other context.